Every round of "change something, then measure again" needs a single command that sends the same prompts through a Claude-powered app and reports a score. The command must also save a result for each individual case, because the failures get read between rounds. A command-line script with these properties is called a runnable eval, and confirming that one exists is the mandatory first step of `/claude-api hillclimb`, the flow for iteratively improving such an app against a fixed eval.